Hana maintains her team's small hand-written HTTP client for the Claude API. A colleague asks for a function that blanks out one entry in an agent's memory history, and she needs to know which headers the function should be able to pass along.

The call is the beta Redact a Memory Version endpoint, `POST /v1/memory_stores/{memory_store_id}/memory_versions/{memory_version_id}/redact`. It lists three optional headers: `anthropic-version`, a string; `anthropic-beta`, an array of AnthropicBeta values; and `anthropic-workspace-id`, a string. The reference examples send the first two with these values:

```
anthropic-version: 2026-10-21
anthropic-beta: agent-memory-2026-07-22
```

Hana sets those two values as her function's defaults and makes the workspace ID an optional argument. The Claude Platform on AWS example does send `anthropic-workspace-id`, while the examples for `api.anthropic.com` and Google Cloud leave that header out.